Human raters can read the explanations that come with Claude's ticket routing decisions and grade how good and how relevant they are. On an example scale running from 1 to 5, the ratings should average at least 4, so scores of 4, 5, 3, and 4 would just meet the goal. Among the criteria for using an LLM to route support tickets, this rating is called the explainability score.